Deciding whether an infringement merits pursuit, and by what means, is the job of `/ip-legal:infringement-triage [context]`. When a DMCA notice must be sent, a received one answered, or a counter-notice drafted, the command is `/ip-legal:takedown [context]`. For an outgoing cease-and-desist, or triage of one that has arrived, `/ip-legal:cease-desist [context]` applies whatever approval routing is required by the user's CLAUDE.md, the plain-English practice profile. All three belong to the IP Counsel Plugin in Anthropic's claude-for-legal repository.